**Q: What goes in 4.1 Overall Design of the NIH/FDA template in the anthropics/healthcare clinical-trial-protocol skill?**

Section 4.1 describes the trial design. The template's list includes a statement of the hypothesis, the phase of the trial, the type of design, and the methods to be used to minimize bias. It also covers the number of study groups/arms and the study intervention duration, whether the trial is single site or multi-site, the name of the study intervention(s), and the names of any sub-studies included in the protocol. As examples of design type, the template offers randomized, placebo-controlled, double-blinded, parallel design, open-label, dose escalation, dose-ranging, adaptive, cluster randomized, group sequential, multi-regional, and superiority or non-inferiority design.